Five minutes and 400ms are the two thresholds that separate noise from possible trouble in the logs of the fictional stack in Anthropic's "Ship Your First Managed Agent" workshop. An auth `upstream identity-provider timeout` usually clears without help after a minute or two, and it should be ignored unless it runs longer than five minutes. A `GC pause` warning counts as normal on any service when it stays under 400ms. A third category has no threshold: `healthcheck OK` debug lines only add volume. All three rules are written in the sample file `memory-seed/known-noise.md` in the anthropics/cwc-workshops repository.